**Q: upsertRule input shape for Tres Finance? Mostly unsure about the accounts part.**

The tres-erp-rule-suggestions skill in the TRES Finance plugin applies rules via MCP with the upsertRule mutation. Its input has six top-level fields: `type` (for example, "CUSTOM_RULE"), `identifier`, `name`, `accounts`, `filters` and `isIgnore`.

The `accounts` object has seven keys. Each is either null or an object with `name`, `value` and `type`:

```json
"accounts": {
  "inventory": {"name": "Digital Assets", "value": "uuid", "type": "asset"},
  "income": null,
  "expense": null,
  "fee": null,
  "gain": null,
  "loss": null,
  "unrealizedGainLoss": null
}
```

This block comes from an example rule named "ETH Inventory", where `identifier` is null and `isIgnore` is false.